When a JavaScript bridge callback never fires in an Android virtual-agent integration, a developer has an ordering question and a naming question to answer. Does the bridge injection happen only once the page has loaded and the SDK has reached readiness? Do the injected handler names agree with the `addJavascriptInterface` names? Both checks come from the Zoom plugin, a partner-built plugin in Anthropic's knowledge-work-plugins repository, whose virtual-agent skill lists them under the heading "Bridge Callback Never Fires" on its Android troubleshooting page.